The notes-hygiene check in `crm-autopilot`, a skill of Anthropic's small-business plugin, flags notes or activities older than 90 days that explicitly contradict the current deal state. Examples are a note saying "customer is lost" on a deal still in an open stage, or a note with an outdated contract amount. The skill tells Claude to add a new note clarifying the current state and never to edit or delete the old one.